A developer of a travel-planning agent on the Claude API wants to know what each effort level costs. To save setup time, he runs one long conversation and flips the top-level effort between turns, logging the cost of each turn. The turns just after a switch look strangely expensive.

The test design is the likely cause. On the Messages API, top-level effort shapes the rendered prompt, and changing it mid-conversation can invalidate all or part of the prompt cache. The re-billed prefix then shows up in the cost of the effort setting under test, as though that setting were responsible.

Effort should stay fixed within any session whose cost is being measured. He should run separate sessions for each effort level and hold the setting constant from first turn to last, which keeps cache invalidation noise out of the comparison.